Before recommending a Power BI add-on for Claude to his consulting colleagues, Ravi wants to know exactly which pieces come with it, by name, so that he can match them to client problems.

The Claude marketplace listing for the Power BI Skills - Automations.app plugin answers this under the heading "What's included." It names six skills:

- power-bi-dax-measures
- power-bi-incremental-refresh
- power-bi-metric-reconciliation
- power-bi-performance-diagnostics
- power-bi-power-query
- power-bi-refresh-triage

Each one targets a different job. In the order above, they cover drafting and debugging DAX measures, planning incremental refresh policies, reconciling reports with source exports, diagnosing slow reports, reviewing Power Query M transformations, and diagnosing refresh failures. Ravi can send colleagues to the listing, where an "Add to Claude" link adds the plugin.